**Decision guide: when to build a dual-era MCP implementation**

Revision `2026-07-28` of the Model Context Protocol (MCP) has no negotiation handshake. *Modern* versions (`2026-07-28` and later) send version, identity and capabilities in `_meta` on each request, while *legacy* versions (`2025-11-25` and earlier) open a session with `initialize`. A *dual-era* implementation supports both. Exactly two pairings break: modern client with legacy server, and legacy client with modern server. One dual-era side is enough to make a pairing work, so the choice depends on what your peers speak.

**You write a client, and every server is modern or dual-era.** A modern-only client works.

**You write a client, and some servers are legacy.** Build a dual-era client with a fallback for each transport that you use.

- Over stdio, probe with `server/discover`. A legacy server answers with a non-modern error or lets the probe time out, and the client then uses `initialize`.
- Over HTTP, send a modern request. A legacy server returns a `4xx` whose body is not a recognized modern error. The client moves to `initialize`, and it may have to go further, to the deprecated HTTP+SSE transport.

**You write a server, and every client is modern or dual-era.** A modern-only server works.

**You write a server, and some clients are legacy.** Build a dual-era server, which takes its cue from the client's opening message. Modern per-request `_meta` leads to stateless handling under revision `2026-07-28`. An `initialize` request leads to legacy semantics under the negotiated legacy version, and they apply to the stdio process on stdio or to the session on HTTP.